Only 18% of multi-step creative tasks were completed fully end to end by the earlier agent, and paying customers bore the failures: studios wasted time and credits, then chained tools together manually. Patching the agent with hand-written guardrails and retries raised the cost of each new addition while leaving the underlying failure in place. End-to-end agentic work could not be offered to enterprise customers with confidence. This was the situation at the AI creative platform Magnific, measured in its own evaluations, before it moved its agent to Claude.